Runners preparing for a city marathon ask the race app where to drop their bags, and the evidence panel shows the entire participant handbook. The developer sent that handbook through the Messages API to `claude-opus-5-6` as a `search_result` block, which is a content block that lets Claude cite your own material, and she put all of it in one text block.

Claude cites search results in whole text blocks and never in substrings, so a text block is the smallest thing a citation can point at. Tighter citations come from splitting the `content` array into smaller blocks:

```json
{
  "type": "search_result",
  "source": "kb://marathon-handbook",
  "title": "Participant Handbook",
  "content": [
    { "type": "text", "text": "Bag drop is beside the north gate." },
    { "type": "text", "text": "Water stations appear every three kilometers." },
    { "type": "text", "text": "The course closes after six hours." }
  ],
  "citations": { "enabled": true }
}
```

Now a citation can cover the bag-drop block alone. Citations are off by default, so `"enabled": true` must be set.